**Q: I was going to key a Terraform map by `display_name` from `anthropic_beta_skills`, since every skill has its own distinct name. Sound OK?**

That assumption doesn't hold. In the Anthropic Terraform provider's `anthropic_beta_skills` data source, `display_name` is a human-readable, single-line label for a skill, at most 255 characters long, and it is not unique. Two skills can carry the same label. What you can rely on is its presence: `display_name` is always set, because when it is omitted at creation it is derived from the `name` in the SKILL.md frontmatter. For map keys, use `id`, the skill's unique identifier, and keep the label as the value.

```hcl
data "anthropic_beta_skills" "all" {}

output "labels_by_id" {
  value = { for s in data.anthropic_beta_skills.all.items : s.id => s.display_name }
}
```